**The `failed` flag in a Python browser use loop**

`failed` is the boolean that enforces the halt rule (stop at the first error, answer the rest) when Python code handles calls from the Claude API's browser use tool, `browser_toolset_20260801`. `handle_browser_action` is your own dispatcher, and other tools are routed where the loop skips blocks.

```python
NOT_EXECUTED = "Not executed: an earlier action in this turn failed."

tool_results = []
failed = False
for block in response.content:
    if block.type != "tool_use" or block.toolset_name != "browser":
        continue
    result = {"type": "tool_result", "tool_use_id": block.id, "toolset_name": "browser"}
    if failed:
        result["content"] = NOT_EXECUTED
        result["is_error"] = True
    else:
        try:
            result["content"] = handle_browser_action(block.name, block.input)
        except Exception as err:
            result["content"] = f"Error: {err}"
            result["is_error"] = True
            failed = True
    tool_results.append(result)
```